**Why MCP servers could not count on unsolicited requests**

A Model Context Protocol (MCP) server author who wanted to send requests unprompted had no dependable channel under the 2025-11-25 specification. The stream that permitted JSON-RPC requests and notifications unrelated to running client requests was Streamable HTTP's GET SSE stream, and using that stream was entirely optional. SEP-2260, created 2026-02-16, pointed to this unreliability while arguing for request association.